`path_prefixes` and `allowed_hosts` together decide which of Claude's requests a Claude Tag Bundle credential applies to, and each has a limit. `path_prefixes` takes at most 8 entries of up to 128 bytes each. `allowed_hosts` takes from 1 to 100 entries, so it can't be empty. The Claude Tag API, in beta for Claude Enterprise organizations only, answers a request that breaks one of these limits with `400` and no error code.